**We have an eval. If I give an unattended `/claude-api latency-optimize` run a small budget, do I get solid numbers back?**

Expect directions with rough sizes. When the project has an eval, meaning a test that shows whether answer quality held, an unattended run performs a measured search over latency changes for your Claude API code. That search is cut down to fit the budget you named. A small budget can indicate which changes seem to help and approximately how much, and the run says that this is what the money bought. Where a difference falls inside the noise, the result is "can't tell". The assumptions it made while you were away go in the report.